**`agentProgressSummaries` option**

`agentProgressSummaries` is a boolean option for `query()` in the TypeScript Agent SDK, and it is `false` by default. When set to `true`, it generates one-line progress summaries for subagents and forwards them on `task_progress` events through the `summary` field. The option applies to subagents in the foreground and to those in the background.

```typescript
options: { agentProgressSummaries: true }
```